A tired restaurant owner has reviewed the numbers and types, "Looks fine, go ahead and pay everyone, and nudge those late catering clients." She expects both jobs to finish the same way.

The plan-payroll skill in Anthropic's Small Business plugin treats them differently. It tells Claude never to submit payroll: "The chain stages; the owner submits." That holds even when the owner asks Claude to go ahead. With Gusto connected, the run is staged there and she submits it herself. On QuickBooks Payroll, or with no payroll system, she gets a validated run sheet to key in.

Overdue-invoice reminders can be sent, but only with approval. They stay as drafts until the owner says to send them, either one reminder at a time or as a batch she names.